Dropping thinking blocks from earlier turns of a Claude API conversation is permitted under two conditions. The conversation has to be outside a tool loop, and the block being removed can't sit between two blocks that remain. Thinking blocks are the response blocks that hold Claude's reasoning, and several can occur in a row as a run. A run tolerates no partial changes: editing it, reordering it or deleting a part of it produces a 400 error.